**Decision guide: who can pay for this Claude API request?**

With Linked billing, a beta feature of Claude Platform OAuth, a customer connects their Claude organization to your app, and your back end uses the `billing_policy` field to choose the payer for each request. Some kinds of request take that choice away. Ask these questions before you mark a request for the customer.

**Will the request go into a Message Batch?** Then you pay. Omit `billing_policy` or set `bill_to` to `self`, and the usage is billed to your organization like any other batch usage. Marking it for the customer gains nothing: the request's result is `errored`, the error is an `invalid_request_error`, and no one is billed for it.

**Does the request use billable code execution features?** Then you pay for this one too. The API answers a customer-billed request that uses those features with a 400.

**Is it a Messages API request without billable code execution?** Then it can bill the customer, provided that the customer is eligible and directed the usage. The model doesn't restrict you, since the Messages API supports Linked billing on every model, with Beta status.

| Request | Can the customer pay? | If marked for the customer |
| --- | --- | --- |
| In a Message Batch | No | `errored`, `invalid_request_error` |
| Uses billable code execution | No | 400 |
| Other Messages API request | Yes | Billed to the customer's organization |